No error appears in the logs of a PHP gradebook analytics add-on, but a branch of its code has quietly stopped running since the move to v1 of the Claude API PHP SDK (API version `2026-10-21`). The branch checks a tool definition for a setting that the add-on itself supplied as an enum case a few lines earlier.

In v1, an enum case passed to `with()` or to a setter is stored as the case's value. Reading the property back and comparing it with the case yields false, and nothing throws, so the bug is silent. Compare with `->value`:

```php
$tool = CodeExecutionTool20250825::with(allowedCallers: [AllowedCaller::DIRECT]);

// Before
in_array(AllowedCaller::DIRECT, $tool->allowedCallers, true);

// After
in_array(AllowedCaller::DIRECT->value, $tool->allowedCallers, true);
```

Passing the case into `with()` remains valid, and the JSON that the SDK sends is unchanged.